# Troubleshooting Claude Code cloud sessions: verification and steering

These entries cover Claude Code cloud sessions, in which Claude clones a GitHub repository into an isolated virtual machine, works without your active supervision, and creates a pull request at the end. The alternative is a local session, which runs on your machine in Claude Desktop, a terminal, or an IDE.

## The pull request arrived, but it's unclear whether the task succeeded

Check whether the repository has automated tests. A test suite gives Claude an easier way to verify its own work before finishing, so adding one is worth considering for any repository you delegate tasks on. In a refactor, for example, the suite lets Claude check that existing functionality still works. Once tests exist, a line such as this one in the prompt points Claude at them:

```
Ensure all tests still pass.
```

## The task is running and you now see that Claude needs direction

Choose "Open in CLI". That option is the one to use when you discover partway through a cloud task that you have guidance to provide.

## You keep wanting to intervene in cloud tasks

The tasks may be a poor match for the cloud. Notice your own reaction before launching one: if it is "I'll need to see how this goes first," think about running the work in a local session instead. Locally you get immediate feedback, can watch Claude in real time, and can stop or redirect it early. That suits exploratory work and problems where you don't yet know the right approach, while cloud sessions suit tasks you can describe exactly at the start.